**`git grep` on macOS in Claude Code**

`git grep` uses the C locale in most commands that Claude runs on macOS, starting with Claude Code 2.1.314. The change is specific to macOS and covers most commands rather than all of them. Its purpose is to avoid a reported memory leak in macOS's regex library, which concerns files that aren't valid UTF-8.